`state` is a field of each entry in `history-import-status.json`, the file where Claude Desktop 4.16336.0 and later track the migration to Claude Enterprise. It has four values:

* `complete`: every step that applies on this computer has run, and `completedAt` is when Claude first found the entry complete.
* `in_progress`: `pending` lists the steps that haven't run yet.
* `nothing_to_copy`: there is nothing to migrate, the steps left in `pending` don't run, and `reason` says why.
* `unknown`: Claude can't read its own record of the migration and stops it for this user, so ask your Anthropic account team.